Sending a slow tool's result to Claude later is one thing, and writing async functions in Python is another. The first is the async tools feature of the Claude Messages API, which rests on a `status: "running"` tool result, a later result for the same call, and the wait tool declared in `tools`. The second is a matter of application code with no link to that feature, and it is where Python's `AsyncAnthropic` and `@beta_async_tool` belong.